Text fragments in a Java screenwriting assistant get appended to whichever speech bubble was drawn last, and some end up in the wrong one. The developer needs a dependable way to match each fragment to its message.

Claude Managed Agents (beta) has two event delta types, sent on stream connections that opt in with `event_deltas` (`eventDeltas` in Java). `event_start` signals that a previewed event has started generating, and it carries the upcoming event's `type` and `id`. `event_delta` carries incremental content for a previewed event, identified by `event_id`. That field is `eventId` in Java, `eventID` in PHP, and `EventID` in C# and Go.

The assistant can open a bubble on `event_start`, key it by `id`, and route each `event_delta` by its `eventId`. Both types are stream-only and never persisted, so they won't appear in the session's event history.